How far does the relicensing reach for a Java project upgrading to Claude API version `2026-10-21`? It reaches the whole Claude API Java SDK. Versions released earlier keep the MIT License, and no source code has to change. If you record dependency licenses, mark Apache 2.0 on the upgraded version of every artifact under `com.anthropic`.